Joining a webinar through the Zoom Meeting SDK for Web Client View calls for an email address, passed as `userEmail`, although that parameter is otherwise optional. An app can also attach its own identifier of at most 36 characters as `customerKey`. Every join needs the backend's JWT in `signature`, the `meetingNumber` (string or number) and a `userName`. The method that receives all of these values is `ZoomMtg.join()`.

```javascript
ZoomMtg.join({
  signature: signature,
  meetingNumber: '1234567890',
  userName: 'User Name',
});
```